A data engineer at a publishing house downloads activity for every Claude project and then throws away all but two of them, keeping only one team's usage.

The Claude API's beta Get Chat Project Usage endpoint (Claude Enterprise plan, `read:analytics` scope) can narrow results on the server with `filter[]`. Each value is written as `dimension:value`, for example `filter[]=rbac_group_id:{id}`. Repeating the parameter means OR within one dimension and AND across dimensions, with at most 100 entries. Three dimensions work: `project_id`, `rbac_group_id` and `user_id`. Any other dimension returns 400. The request below means either project, and that RBAC (role-based access control) group.

```bash
curl -G https://api.anthropic.com/v1/organizations/analytics/apps/chat/projects \
    -d 'date=2026-05-04' \
    -d "filter[]=project_id:$PROJECT_A" \
    -d "filter[]=project_id:$PROJECT_B" \
    -d "filter[]=rbac_group_id:$GROUP_ID" \
    -H 'anthropic-version: 2026-10-21' \
    -H "Authorization: Bearer $ANTHROPIC_API_KEY"
```